A defect that already exists on the base branch of a Claude plugin marketplace could block a PR that has nothing to do with it. One setting prevents this by turning per-entry invariant errors (I3 to I6 and I8 to I11) into warnings for entries the PR left untouched. It does not soften I1, I2 or I7, the whole-marketplace invariants that always error, and `fail-on-warnings` cancels its effect. The setting is `scope-errors-to-changed: true` on the `validate-plugins` action in anthropics/claude-plugins-community; its default is `false`.